**I'm moving to a Claude account on a new email. My plan was to delete the old account first and sort out the subscription and phone number afterwards. Any problem with that?**

That order is backwards. When you switch to a Claude account with a different email address, deleting the old account is the last step. First cancel its paid plan, if it has Pro or Max, under Settings > Billing. Next, ask the Support team to unlink your phone number from the old account if you want to verify the new one with it.

Once the subscription is cancelled and the number is unlinked, delete the old account from Settings > Account. Deletion is permanent and ends access to saved chats, so export any data you want to keep beforehand.